**Q: Claude Code saved a memory about my project that's out of date. Can I remove it from inside VS Code, or is on/off my only choice?**

You can remove it. In the Claude Code VS Code extension, type `/` in the prompt box to open the command menu and select **Memory**. That entry turns auto memory on or off with extension v2.1.274 or later.

From extension v2.1.275, the same entry also lets you read, edit or delete saved memories. Those three actions are available while auto memory is on, so keep it on while you correct or delete the outdated memory.